A plugin author who wants to be found by people browsing for plugins and connectors on claude.ai or in Cowork can submit to the catalog those users see. The same listing extends to people who work in Claude Code. Submissions go in through a developer portal, located at claude.ai/directory/manage. The catalog itself is Anthropic's directory, which users open at claude.ai/directory.